A debate-practice app stores sessions along with the model's thinking blocks, the content blocks that hold its reasoning, and resends them on each turn. Staging and production use different accounts, and engineers copy saved sessions between them. The app also rewrites its system prompt every round to show the current score.

Two habits need to change for Claude Haiku 5.5 on the Messages API. First, a stored conversation should be replayed through the account that produced it, so production sessions stay on the production account. Second, code that sends thinking blocks back should keep the conversation append-only: leave `system`, `tools`, and earlier `messages` exactly as they were between requests, and only add new turns at the end. The score can travel in the newest user message instead of an edited system prompt.